**Wanting a denylist or per-tool settings in an older MCP connector integration**

An older integration with Claude's beta MCP connector may keep its tool settings inside each Model Context Protocol (MCP) server definition. The more flexible pattern, which offers allowlists, denylists and configuration for individual tools, places them in the request's `tools` array as MCPToolset objects. A toolset with no `default_config` or `configs` leaves all tools enabled:

```json
{
  "tools": [
    { "type": "mcp_toolset", "mcp_server_name": "example-mcp" }
  ]
}
```

Relocating the settings is half of the migration. The other half is changing the beta header to `mcp-client-2025-11-20`, which replaces the deprecated `mcp-client-2025-04-04`.